**Sorting Claude Tag domain entries by age and owner**

A report that orders allow and block entries by date and groups them by Bundle finds what it needs in responses from the Claude Tag API (beta, Claude Enterprise organizations only). The times of creation and last change are RFC 3339 values in `created_at` and `updated_at` (`CreatedAt` and `UpdatedAt` for C# and Go, `createdAt` and `updatedAt` for Java and PHP). The owning Bundle is in `bundle_id`. Read-only entries show `true` in `read_only`. Every entry also carries `match`, `action`, an `id` prefixed with `apr_`, and the fixed `type` of `bundle_domain`, which Java exposes as `_type()`.